**I've never touched Claude Code. Does Anthropic have a beginner session I can watch on my own schedule, or is it all live events?**

Anthropic offers "Claude Code: Foundations," a webinar that is available on demand, so you can watch it whenever you like. It runs one hour and is presented by Anthropic's Claude Code specialist team as a hands-on introduction for people who are new to Claude Code. The session relies on live demos throughout, and those demos run against a real service, so you see the tool working on actual software.